**Q: After I stripped the environment key from our per-session sandboxes, the worker started complaining that it needs one. A teammate wants to add it back. What should we try first?**

Leave it out. In a self-hosted Claude Managed Agents environment, `ANTHROPIC_ENVIRONMENT_KEY` grants access to every session, so restoring it is not the fix, whatever the error text asks for. Check two things.

First, look at the version inside the container image. Running on the work secret alone needs `ant` CLI 1.32.0, Python SDK 1.5.0, TypeScript SDK 0.125.0 or Go SDK 1.72.0, or later.

Second, confirm that `ANTHROPIC_WORK_SECRET` is set from that item's `work.secret`, without printing the value. If you dispatch through `ant beta:worker poll --on-work`, the CLI doesn't set it for your script, which has to read it from the stdin JSON with `jq -r '.secret // empty'`.